Tomasz, a contractor setting up a client's cloud accounts, plans to write the Terraform for a customer-owned bucket that will receive inference data from Anthropic. His habit is to declare everything first and sort out access rights afterwards. Here the order matters.

In the Anthropic Terraform provider, the resource for such a bucket is `anthropic_beta_external_storage`, added in version 0.2.0 (2026-12-15). Two things have to happen before he creates it. First, Anthropic has to enable External Storage for the client's organization. Second, the bucket and Anthropic's access to it have to be in place, because creating the storage also activates it.

His sequence is therefore: get External Storage enabled for the organization, create the bucket, grant Anthropic access to it, and only then apply the `anthropic_beta_external_storage` resource.